**A whole thread stalls at a rate limit**

All activity in a thread stops when a script's call meets a rate limit on the organization's sessions, and it stays stopped until the server tries that call again later. Other slowdowns have different causes. A large pile of output that the agent hasn't read can get scripts paused. An individual call may start late because other calls are executing or need your answer, or because the agent is responding, listing the thread's scripts or ending one. The server behaves this way in Claude Managed Agents sessions with async tools, a beta feature.